A wholesale coffee roaster's developer has a zipped update of the account managers' plugin and wants a short Python step to ship it, without assembling an HTTP upload by hand. The Anthropic Python SDK wraps the Claude Enterprise Plugins API call that adds a version to an organization-owned plugin in a `manual` marketplace.

```python
import anthropic

client = anthropic.Anthropic()

with open("dist/sales-toolkit.zip", "rb") as archive:
    version = client.organization.plugins.versions.create(
        "plugin_01Hq3vX8kZcN2mB7pR4tY9wL",
        files=[archive],
        release_notes="Adds the call-prep command.",
    )

print(f"id: {version.id}")
print(f"manifest_version: {version.manifest_version}")
```

The archive is opened in binary mode and passed inside a list as `files`. The plugin ID goes first, as a positional argument. The returned object is the new version, with its `id` and `manifest_version` available as attributes. An Enterprise Admin API key with the `write:plugins` scope is required.